A Developer API key is a secret created in the Claude Console and sent with each request that calls Claude. It doesn't belong in source control, in client-side code or in prompts. Store it in a secrets manager and rotate it on a schedule. If you think a key has leaked, disable it or delete it.